**Applying per-tool rules to tool output in Inference hooks**

A rule that scans output from one particular tool doesn't have to search the transcript for the original call, because Inference hooks repeat `tool_name` beside the output. Your AI security server (Inference hooks require a Claude Enterprise organization) gets that output as newline-joined text in `content`. An image or other binary part shows up as a placeholder marker, never as bytes. Failure is flagged by `is_error`, and `tool_use_id` points back to the `id` of the `tool_use` block if you need the call's arguments. The block that carries these fields has the type `tool_result`.